**Q: Updating a federation rule from Go is a PUT or PATCH, right? My request logging filter only watches those verbs and it never catches anything.**

It's neither. In the Anthropic Go SDK, `client.Organization.Federation.Rules.Update` sends a POST to /v1/organizations/federation_rules/{federation_rule_id}, so your filter needs to include POST. It takes the context, the rule's ID as a string, and an `anthropic.OrganizationFederationRuleUpdateParams` body.

Reading a single rule uses the same path with GET, through `client.Organization.Federation.Rules.Get`, which needs only the context and the ID. Each call returns a `*anthropic.FederationRule` and an `error`.

```go
// client is your SDK client; ctx is a context.Context.
rule, err := client.Organization.Federation.Rules.Get(ctx, federationRuleID)

var body anthropic.OrganizationFederationRuleUpdateParams // fill in before calling
updated, err := client.Organization.Federation.Rules.Update(ctx, federationRuleID, body)
```